Your JWKS (JSON Web Key Set) is what a Claude Platform OAuth (beta) client assertion's `kid` header points into. The assertion is the JWT from your identity provider, and its `kid` must identify a key in the set. Should that key declare an `alg`, the declared algorithm must be the one used for the signature. A further rule covers the set as a whole: each signing key needs a `kid`, and a single key without one makes the entire set unusable.